A live captioning helper streams Claude's output from Amazon Bedrock and logs every event it receives. After the upgrade to the `anthropic` Python SDK 1.x, the developer compares logs and sees that one odd item, carrying Bedrock's own metrics, no longer appears. It looks as if the stream is losing data.

The absence is intended behaviour. When streaming from Bedrock, SDK 1.x skips event types that it does not know, whereas 0.x yielded them to the calling code. The only known case is the `amazon-bedrock-invocationMetrics` frame, which holds invocation metrics. Skipping is limited to unknown types, so that frame is the expected difference between the two logs.

If the captioning code only logged or discarded the frame, nothing needs fixing. If it depended on the metrics inside, those are unavailable from the stream on 1.x, and the SDK asks such users to open an issue.